**Q: I'm new to all this. If I hand Claude for Healthcare's ICD-10-CM Coding Skill a doctor's note, what do I actually get back, and how does it get there?**

You get the diagnosis codes that a coder would submit on the claim for that encounter. The input is a clinical note, such as a visit note, an encounter summary or a discharge note.

The ICD-10-CM Coding Skill works in three parts. Claim selection decides which conditions belong on the claim and which stay off. Documented specificity means coding exactly what the clinician wrote, at the level of detail the note supports. Verified lookup confirms every code against a current ICD-10-CM source instead of recalling it from memory. The result supports a certified coder's review and does not replace it.